# Expired, archived, or not found? Questions about unreachable Claude Code cloud sessions

Several different conditions can make a Claude Code cloud session, a session running on cloud infrastructure, seem gone. Each has its own remedy.

**`claude --teleport` says `Remote Control session expired`. Why does it mention Remote Control?**
Teleport and cloud sessions share the Remote Control session infrastructure, so expiry and authentication errors from `--teleport` carry that name. `Access denied` belongs to the same group. The connection token lasts only a short time and is scoped to your account.

**How do I get back in?**
Refresh your credentials by running `/login` locally, then connect again. Also verify that you are using the account that owns the session.

**The session was waiting for my approval and then expired. Is that expected?**
In an Anthropic-hosted environment, yes. The VM pauses after a stretch of inactivity and may be reclaimed afterward. Time spent waiting for you to approve an MCP connector tool call, or to sign in to an MCP server, is treated as inactivity, so expiry can happen during that wait. Reopen the session from claude.ai/code to get a fresh VM.

**`claude --cloud <session-id>` reports `cloud session <id> is archived and cannot accept new messages`. What now?**
The session has been archived and rejects further messages. Start a new session.

**It reports `Session not found: <id>`. Did the session expire?**
The message means that the ID or URL you passed matches no session you have access to. Look at the session's claude.ai/code URL and check your value against it.